**Our MCP server needs OAuth. I heard Anthropic favors something called CIMD for registering clients. True?**

True. CIMD stands for Client ID Metadata Documents, and the latest Model Context Protocol (MCP) spec as of April 22, 2026 supported it for client registration. For servers that require OAuth, Anthropic called CIMD its recommended approach to auth because it gives users a fast first-time auth flow and far fewer surprise re-auth prompts. Anthropic said the capability was supported in the MCP SDKs, Claude.ai and Claude Code, and was being broadly adopted across the industry.